Video, share and audio raw data all get the same memory mode when the example Linux bot starts the Zoom Video SDK: `videoRawDataMemoryMode`, `shareRawDataMemoryMode` and `audioRawDataMemoryMode` are each assigned `ZoomVideoSDKRawDataMemoryModeHeap`. Four further settings go alongside them:

```cpp
init_params.domain = "https://zoom.us";
init_params.enableLog = true;
init_params.logFilePrefix = "bot";
init_params.enableIndirectRawdata = false;
```

All seven values live in one `ZoomVideoSDKInitParams` object, named `init_params`, that the Session Join Pattern example of the partner-built Zoom plugin (anthropics/knowledge-work-plugins) hands to the SDK's `initialize()` call.